**Do I need to learn flags for the Claude model upgrade command?**

*First week on a project that calls the Claude API. A coworker said Claude Code can bump our model version, but I can't find a list of options. What's the syntax?*

You write the request in plain language. The `claude-api` skill, an open-source Agent Skill bundled with Claude Code, has a `migrate` subcommand that moves a codebase to a newer Claude model. Type the subcommand, then say what you want:

```text
/claude-api migrate this project to the latest Claude Opus model
```

While it edits, the skill explains each change and gives the reason for it. Since you're new to the codebase, read those explanations as they appear: they tell you what the move to the newer model required in your code and why.